**What SEP-1302 expects of an MCP Working Group**

SEP-1302, a Final Model Context Protocol (MCP) governance proposal created on 2025-08-05, gives a Working Group two ways to meet expectations. The group can make progress at least monthly towards one or more SEPs (MCP proposals) or spec-related implementations, or it can hold maintenance responsibilities for a Project. In addition, the group's Facilitator or Facilitators, who informally shepherd or speak for the group, are responsible for fielding status update requests from community moderators or maintainers. The SEP is a historical record and does not show later changes.